Nightly, a laundromat chain's Node service dumps machine cycle counts to `data.csv` on disk. The developer's first prototype read the whole file into a string and glued it onto the message for the agent, which felt clumsy.

For Managed Agents on Claude Platform, the file can be uploaded directly. In the TypeScript SDK, `client.beta.files.upload` (beta namespace) takes a `file` parameter that can be a Node read stream, so `fs.createReadStream` is enough:

```typescript
import fs from "fs";

const file = await client.beta.files.upload({
  file: fs.createReadStream("data.csv"),
});
```

Order matters. The upload comes before the session, which is the agent run that mounts the file, because session creation needs `file.id`:

```typescript
const session = await client.beta.sessions.create({
  agent: { type: "agent", id: agent.id, version: agent.version },
  environment_id: environment.id,
  async_tools: { type: "enabled" },
  resources: [{ type: "file", file_id: file.id, mount_path: "/data.csv" }],
});
```

The agent and the environment must already exist as well.